Yesterday a developer on a hiking-trail guide app hit Google's "Access blocked" page while opening the Claude Console and used it to request access. Today the administrator wants to act on that request and asks whether she must add the app from scratch by client ID.

For Claude Models on Google Cloud (Anthropic managed), two shortcuts exist. Both start in the Google Admin console at **Security > Access and data control > API controls** and need the **Service Settings** privilege.

- When someone requested access, she clicks **Apps pending review**, points to the app and clicks **Configure access**.
- When the app already appears under **Configured apps**, she clicks **Manage App Access**, points to it and clicks **Change access** rather than **Configure new app**.

Her case is the first. Afterward she makes the same **Scope** and **Access to Google data** choices that a new app requires. Changes can take up to 24 hours.